Every reply in a bicycle-repair chat app should sound like a patient mechanic and list the tools needed first. The developer currently opens each conversation with a pretend customer message that spells out those rules.

Standing instructions of this kind are a system prompt. In the Claude API TypeScript SDK, it belongs in the top-level `system` parameter of `client.messages.create`, next to `messages`. The simpler of its two forms is a plain string:

```typescript
const response = await client.messages.create({
  model: "claude-opus-5-6",
  max_tokens: 16000,
  system: "You are a patient bike mechanic. List the tools needed first.",
  messages: [{ role: "user", content: "My chain keeps slipping." }],
});
```

The other form is an array of text blocks, which lets a block carry `cache_control` to mark it for prompt caching:

```typescript
system: [
  { type: "text", text: STABLE_SYSTEM, cache_control: { type: "ephemeral" } },
],
```

Here `STABLE_SYSTEM` holds the unchanging instruction text.